Every release of an internal application at a media company is pushed out by hand, and the DevOps specialist responsible is tired of repeating the steps. The application is built on a DataRobot application template, and she wants an automated pipeline with the infrastructure defined in files.

The relevant skill is `datarobot-app-framework-cicd`, one of those included in the DataRobot Agent Skills plugin on the Claude marketplace. It offers guidance for setting up CI/CD pipelines, meaning continuous integration and continuous delivery or deployment, for DataRobot application templates. Three tools are named in its description: GitLab, GitHub Actions, and Pulumi, with Pulumi serving for infrastructure as code, the practice of defining infrastructure in source files.

The description says to use the skill when setting up CI/CD pipelines. A request for a GitHub Actions pipeline for her template, with Pulumi handling infrastructure, is within what it covers.